**Code review: an indexing loop that drops the text**

A learner working through the Claude Academy course "Claude with Google Cloud's Vertex AI" submitted Python code for the storage step of retrieval-augmented generation (RAG). The draft looped over the embeddings alone and discarded the text chunks after embedding them, on the reasoning that a similarity search compares only vectors.

**Comment 1: the text has to be retrievable.** An embedding is an array of numbers with no direct meaning to a human reader. When a search returns the most similar embeddings, a developer needs the actual text for two purposes: understanding what was found, and using it to generate a response. With the chunks thrown away, a successful search would yield nothing readable.

**Comment 2: pair each vector with its chunk.** The course's version zips the two collections and saves the text alongside each vector:

```python
store = VectorIndex()

for embedding, chunk in zip(embeddings, chunks):
    store.add_vector(embedding, {"content": chunk})
```

`VectorIndex` is the custom class that serves as the course's vector database. Besides storing vectors and calculating distances with cosine similarity, it handles document retrieval, and the `{"content": chunk}` dictionary supplies the readable content that retrieval hands back.

**Comment 3: an ID is an alternative.** The learner asked whether the full text must live in the vector store. It does not have to. Some RAG implementations keep only an ID with each embedding, and that ID points back to the original text. The course stores the content directly with each vector for simplicity. Either design gives a path from a matched vector to its text, which the draft lacked.